**I'm eager to start. Should I just upload my lab files to Claude and see what happens?**

AI Fluency for Scientists, the beta course on Claude Academy, recommends a planning step first. Before you give an AI your work, decide how you intend to collaborate with it, and work out which data you are comfortable sharing. The opening section of the course, "Lay the groundwork," is devoted to this. When you finish it, you should understand several different approaches to working with AI and have your own rules for what you are willing to share. Those rules then guide what you upload.